**`microsoftAuthBroker` and `continuousAccessEvaluation`**

`microsoftAuthBroker` is the setting that chooses how users sign in with the local Microsoft 365 connector, which is built into Claude Desktop on third-party inference and runs on each user's device. `continuousAccessEvaluation` is another setting of the same connector, related to token storage and sign-out. Beyond these settings, administrators can audit the tool calls made through the local connector.